**New CA is added to the tunnel. Is updating the server cert on our main cluster enough, or do the others need it too?**

All of them need it. On a Claude Enterprise MCP tunnel where you supplied the server certificate, deploying from the new certificate authority (CA) means renewing the server certificate from that CA on every install, with none skipped.

Check the renewed certificate as well, and use the new CA's `ca.crt` for that check rather than the old one. An install left on a certificate from the old CA would start failing requests as soon as an Owner revokes that CA, and would keep failing until an Owner adds it again or you replace it.